Some things an agent should hear about are not a change to a particular resource URI: a production incident being opened, for example, has no single resource behind it. In the Model Context Protocol (MCP), such domain-specific occurrences are the job of events, a primitive introduced by SEP-3415, the Events extension (Final, created 2026-10-05). Learning that a known resource changed is still handled by `notifications/resources/updated`, which the extension leaves untouched. Servers are allowed to offer resource watching as an event type too, yet neither mechanism depends on the other.